Bash sandboxing in Claude Code leaves reads largely open. The feature runs Claude's shell commands under limits set by the operating system, but with its default settings those commands can still read most of your files, and that includes many credentials. Turning the sandbox on therefore doesn't hide those files from Claude's commands by itself. If there are particular files that sandboxed commands shouldn't read, you can deny access to those specific files.